**Q: I'm new to Claude Code self-hosted environments. Do I have to keep a bunch of runner machines up all day waiting for sessions? That seems wasteful.**

No. On-demand runners let you boot one runner per session instead of operating a fixed fleet. A runner is the process you deploy to execute Claude Code cloud sessions on your infrastructure.

The piece that makes this work is the orchestrator, a separate, stateless subcommand. It polls Anthropic for spawn requests, and there is one request for each session that is queued with no runner available. For every request it runs a `spawn-runner` hook that you write. The hook submits a workload to your platform, such as a Kubernetes Job, an EC2 instance or a Nomad dispatch. Self-hosted environments are in public beta on Team and Enterprise plans.